**Q: Claude throws AADSTS53000 when it touches SharePoint. I'm on my work laptop now, so why is it complaining?**

With Claude's Microsoft 365 connector, `AADSTS53000` means that a Microsoft Entra Conditional Access policy requires a compliant device. The similar code `AADSTS530003` means that a policy requires a managed device.

The machine you're using at the moment isn't what Entra checks. The requests from Claude's servers carry the device recorded when you connected Microsoft 365, not your current one. For either code, you need to reconnect Microsoft 365 from a device that meets the policy, which you can do in Customize > Connectors. Admins shouldn't work around these errors by excluding Anthropic's IP ranges, since that would turn the device check off for the connector.